At a small print shop, Tomasz built an assistant app that talks to a quoting server. The server sometimes asks the app to have a model draft a customer estimate, and the app passes each draft straight back. Staff only discover a badly worded estimate after the server already has it.

The Model Context Protocol (MCP) describes a checkpoint for this moment. In sampling, a server sends `sampling/createMessage` and the client returns the model's message as a `CreateMessageResult`. The client should inform the user before returning that message. The user can then inspect the response and decide whether the server is allowed to see it, which keeps a human in the loop. Tomasz's app should show the draft first and return the result once a staff member allows it.

Protocol version 2026-07-28 deprecates `CreateMessageResult` (SEP-2577); it remains specified for at least twelve months.